**Counting every approval of a connector request**

A tally built only on `admin_connector_request_resolved` entries in the Compliance API's Activity Feed will normally miss approvals by owners. In a Claude Enterprise organization, an owner approves a request by adding the connector in claude.ai, and that usually leaves just one activity. The same activity also appears when a key's approval, made through the beta Connectors API, adds the connector. Its name is `mcp_server_created`.